**Claude API calls vanish from the monitoring dashboard after an SDK upgrade**

Rafael is on call for a travel booking service. The team upgraded the Anthropic Python SDK from `0.x` to v1 without touching the client code, which passes only plain values such as `timeout=30.0` and `max_retries=3`. Requests succeed, yet his traces no longer show them.

Version 1 replaced `httpx` with the compatible fork `httpx2`. Code that passes plain values likely needs no change, because the switch affects code that hands `httpx` objects to the SDK or inspects the ones returned. The exception is tooling that hooks `httpx` itself: tracing / APM instrumentation and HTTP mocking libraries. These keep running but silently miss the SDK's requests until pointed at `httpx2`.

Rafael fixes it at the top of the application's entry point, before anything imports `httpx` (a later call raises a `RuntimeError`, and libraries should never make this call for their users):

```python
import httpx2

httpx2.alias_httpx()
```